**We're running one agent server on AWS, one on Vault, and one on GCP. Is granting access the same job three times?**

Two of the three match. For a self-hosted Claude Managed Agents server, the files that you need are in the `iam/` directory of the archive. On AWS Secrets Manager, replace the placeholders in `aws-secrets-manager-policy.json`. On HashiCorp Vault, replace the placeholders in `hashicorp-vault-policy.hcl`. In both cases you then attach the policy to the identity that the server runs as.

Google Cloud Secret Manager follows a different procedure. Open `gcp-secret-manager-role.yaml` and run the commands that its comments contain. Whichever manager you use, the aim is one server identity confined to the prefix that you reserved for the server's secrets.